Patches can be drafted for a pull request whose Claude Security scan has finished earlier, without scanning again. In that mode the ci-review skill of the Claude Security plugin for Claude Code finds the report directory containing `CLAUDE-SECURITY-COMPLETE`, runs its suggest-patches step there, and goes straight to its final report. It does not scan, re-check earlier findings, write the completion mark or explain findings, even where the patch step would normally lead on to the re-check. The probe file turns this mode on by setting `fixes_only` to `true`.